**Questions from a team porting a Claude integration**

*We call the first-party Claude API today. Why might we move to a cloud platform?*
Claude on AWS, Google Cloud, or Microsoft Azure is integrated with that provider's billing and IAM (identity and access management). The usual reasons to move are an existing cloud commitment, particular compliance requirements, or wanting cloud charges on one bill. Confirm first that your features are there, because availability and release timing are set per platform.

*Someone said "we'll use Bedrock." Is that specific enough?*
Not quite. Amazon Bedrock has a pair of documented Claude integrations: `bedrock-mantle`, titled Claude in Amazon Bedrock, and `bedrock-runtime`, titled Claude on Amazon Bedrock. Bedrock is partner-operated, and it is distinct from the Anthropic-operated Claude Platform on AWS.

*Do our credentials carry over?*
On a cloud platform, you authenticate with that platform's own credentials.

*Before migrating, we want to know which workspace our current traffic runs in. How?*
Read the headers of a Claude API response. `anthropic-workspace-id` gives the ID of the workspace that the credential resolved to, in a form like `wrkspc_01AbCdEfGhJkLmNpQrStUvWx`. It is sent even if that workspace is your organization's default one. Beside it, `anthropic-organization-id` tells you which organization the credential belongs to.

*Will our 40 MB Messages requests still work?*
They fit under the first-party limit of 128 MB. They exceed Bedrock's 20 MB cap, the 30 MB cap on Claude Models on Google Cloud (Google managed), and the 32 MB supported by Claude Platform on AWS, Microsoft Foundry, and Claude Models on Google Cloud (Anthropic managed).